**Q: How many tools does the ActiveCampaign connector for Claude have, and what do they cover?**

Its listing in the Claude marketplace gives the count as "390+ tools" and names five areas: campaigns, automations, contacts, deals, and reporting. The listing also offers four examples of what you can do with them. You can run campaign reports, audit automations, check audience health, and review your pipeline. It describes all of these as "grounded in your account data," meaning they draw on what is in your own ActiveCampaign account. Both the figure and the coverage are the listing's claims about the connector.